Conversation title text appears in the Claude Desktop application events sent to an agency's telemetry collector under two conditions in Claude for Government: the event log is sent at **Informational** or **Debug**, and **Prompts** is selected in **Telemetry content capture**. The other levels are **Off**, **Warnings and errors**, and the default, **Errors only**. This log is sent in addition to usage telemetry, and its level is chosen on the admin portal's **Config** page with **Application event level (Claude Desktop)**.